**Q: What are the Go calls to start a Managed Agents session, look it up afterwards and modify it?**

The Anthropic Go SDK puts all three under `client.Beta.Sessions`, in its beta namespace. `New` creates a session with POST /v1/sessions. `Get` reads one with GET /v1/sessions/{session_id}, and `Update` sends POST to /v1/sessions/{session_id}.

```go
// newParams is an anthropic.BetaSessionNewParams
session, err := client.Beta.Sessions.New(ctx, newParams)

// query is an anthropic.BetaSessionGetParams
session, err = client.Beta.Sessions.Get(ctx, sessionID, query)

// updateParams is an anthropic.BetaSessionUpdateParams
session, err = client.Beta.Sessions.Update(ctx, sessionID, updateParams)
```

All three return `*anthropic.BetaManagedAgentsSession`, so the example reuses one variable. Only `Get` and `Update` take a session ID.